**Q: My ad script runs about 25 seconds when read aloud. I'm guessing Claude's `quickdesign` skill will have to split that into pieces. Am I right?**

Yes. The `quickdesign` skill, which has Claude generate media through the `quickdesign` CLI, gives 15 seconds as the cap for a single Seedance segment. Anything where total speech is longer than 15 seconds counts as a multi-segment promo or explainer, so a 25-second script falls into that category. Length is only one of two triggers. The skill also treats a video as multi-segment when the user wants angle cuts or framing progression, which means a shorter script can end up in several segments if you ask for the camera angle or framing to change as the video goes on.